**`httpx-aiohttp` and the `anthropic` Python SDK 1.x**

`httpx-aiohttp` is a package that a project on the 0.x `anthropic` Python SDK may have pinned so that `DefaultAioHttpClient()`, the SDK's aiohttp-based HTTP client, would work. From 1.x on, that pin is unnecessary: the aiohttp transport ships inside the SDK itself, and the `anthropic[aiohttp]` extra installs only `aiohttp`. If supporting `DefaultAioHttpClient()` was the sole reason for the `httpx-aiohttp` entry, remove it from the dependencies during the upgrade.